**`thinking` on retries from the Claude refusal fallback middleware**

`thinking` needs to be explicit if you want it to survive a retry by the client-side refusal fallback middleware (beta, Claude SDKs). A request that omits `thinking` gets the default of the fallback model, meaning the model that the retry goes to. On Claude Opus 4.8 that default is no thinking. To keep thinking, send this on the request:

```json
{"thinking": {"type": "adaptive"}}
```